Whether an organization picks a service-account key, in-app sign-in or another authentication approach for Claude Desktop on 3P, the Google Cloud preparation is carried out a single time for each project. The administrator needs Owner or Editor access to that project. Before enabling Claude models or granting users access to Google Cloud's Agent Platform (formerly Vertex AI), the opening step is to go to the Google Cloud console and enable the Vertex AI API.